**Exercises with answers: partial output from async tools (Claude Messages API)**

Background: with async tools, an application first answers a slow call with a `tool_result` that has `status: "running"`. Any later `tool_result` carrying the same `tool_use_id` is a late result.

**Exercise 1.** True or false: a late result always ends the call.

*Answer:* False. A late result can have `status: "running"` too. This is a progress update, and it gives Claude output while the work goes on.

**Exercise 2.** Call `toolu_01` started job 12, a suite of 228 tests. So far 120 are done, and `test_login` has failed. Write the progress update.

*Answer:*

```json
{"type": "tool_result", "tool_use_id": "toolu_01", "content": "Job 12: 120 of 228 tests done so far. FAILED test_login", "status": "running"}
```

The block reuses the ID of the original call, and its text makes clear that tests remain.

**Exercise 3.** While a request is in flight, the job prints three more lines. A colleague proposes three updates, one per request. What is the better plan?

*Answer:* Each update costs a request plus a response from Claude, so the proposal pays that cost three times. Hold the lines until the response arrives, join them with line breaks, and send one block. Three blocks for the call in one message aren't an option either, because a message carries one result per call.

**Exercise 4.** Should the block from Exercise 3 mention `FAILED test_login` again?

*Answer:* No. It repeats the job ID, says that the job is still running, and otherwise holds only the three unsent lines.